# How to tune Claude Messages API traffic while staying inside ZDR or HIPAA readiness

This procedure is for organizations that already hold a zero data retention arrangement (Legacy ZDR, or Enterprise Frontier Safeguards ZDR, which is in beta and rated for `api.anthropic.com` only) or have HIPAA readiness enabled. The ratings apply to the Messages API. Under Legacy ZDR, a "Yes" extends to a Covered Model, which otherwise requires 30-day retention, only if your organization qualifies to use that model under the arrangement.

1. **Measure first.** Call `/v1/messages/count_tokens` to count tokens before sending a request. Token counting is fully eligible for ZDR and HIPAA readiness.
2. **Add prompt caching.** It is rated "Yes" under both. Prompts and outputs are not stored, and the KV cache representations and cryptographic hashes stay in memory for the cache TTL, then are promptly deleted.
3. **Adjust request options.** `effort`, `inference_geo` (data residency) and `speed: "fast"` are each eligible for both arrangements. Fast mode uses the same endpoint with faster inference, and ZDR applies whatever the speed setting.
4. **Steer the conversation in place.** Mid-conversation messages with `role: "system"` travel the standard inference path, leave nothing stored server-side after the response, and are eligible for both.
5. **Keep grounding features on.** Citations and search results (the `search_results` source) are fully eligible for both as well.
6. **Treat batching as a separate decision.** `/v1/messages/batches` requires async storage and retains data for 29 days, which places it outside ZDR and HIPAA readiness. For some organizations under EFS ZDR or with Anthropic Human Review off, the Batch API refuses new batches.

Before sending protected health information through any of these features, confirm in the HIPAA Implementation Guide what your business associate agreement (BAA) covers.